Deepak writes content for a marketing agency. A new customer, a landscaping company, needs a site, a services page and a first article about spring planting. Deepak already drafts his ideas in a chat with Claude and would like the building to happen from there too.

The Lindo AI extension covers this. Lindo AI is a website builder platform for agencies, and its extension is listed as a plugin in the Claude marketplace. According to that listing, the extension lets users create websites, pages and blog posts using AI directly from Claude. Each of Deepak's three jobs has a matching tool: `create_website` for the site, `create_page` for the services page and `create_blog` for the article. He gets the extension by selecting "Add to Claude" on the Lindo AI listing at claude.com.